Multi-server setups in the Model Context Protocol (MCP) let one AI application connect several servers and combine their specialized capabilities through a unified interface. An MCP server is a program that exposes specific capabilities to AI applications. A hypothetical personalized travel planner shows the pattern with three of them: a Travel Server handles flights, hotels and itineraries, a Weather Server provides climate data and forecasts, and a Calendar/Email Server manages schedules and communications.